Phase 2, as 21 CFR 312.21 of the Code of Federal Regulations defines it in a footnote quoted by the clinical trial protocol template in Anthropic's anthropics/healthcare repository, includes the controlled clinical studies conducted to evaluate a drug's effectiveness for a particular indication or indications in patients with the disease or condition under study. Such studies also determine the common short-term side effects and risks associated with the drug. They are typically well controlled, closely monitored and conducted in a relatively small number of patients, usually no more than several hundred subjects.